**Q: One customer matches Anthropic's eligibility list by company name only, and another doesn't match at all. How do I score these for zero data retention?**

The name-only match is eligible for zero data retention (ZDR) after you verify that the listed company is the one that has the agreement with you. The customer with no match isn't eligible through the list. You can still apply any criteria that Anthropic approved in writing, and you should check that customer again when a new list version comes out, because the list changes.

The third outcome is a domain match. It counts only if the legal name on the list is the company that has the agreement with you. Otherwise, that customer isn't eligible through the list either.